Birdwatchers upload field notes to a sightings app, and its developer wants to record how large each note is for Claude before requesting a summary. He has found the counting call but is unsure what to send and where the answer appears.

A `count_tokens` request on the Claude API takes two things. The `model` is the ID that will be used for inference, since token counts vary by model. The `messages` value is a list, and for a single piece of text one entry of the form `{"role": "user", "content": text}` is enough. The response carries the count in its `input_tokens` field. In the Anthropic Python SDK:

```python
from anthropic import Anthropic

client = Anthropic()
text = "Two herons at the north pond, 6:40, light rain."
resp = client.messages.count_tokens(
    model="claude-opus-5-6",
    messages=[{"role": "user", "content": text}],
)
print(resp.input_tokens)
```

The underlying endpoint is `POST /v1/messages/count_tokens`.